**What every set of design variants must state up front**

Which plant owns the study, which trade study the variants belong to, what was varied, whether the engineer approved the number of variants before they were generated, and which contract version applies: these five things must be stated whether the variants came from CAD or were typed by hand. In the claude-for-manufacturing plugin they are the required header fields of the variant manifest, respectively `site`, `study_ref`, `parameters_varied`, the boolean `variant_count_confirmed` and the integer `contract_version`.

```yaml
contract_version: 4
site: Fairview
study_ref: TS-2026-014
parameters_varied:
  - { name: rib_count, unit: count, range: [2, 4], step: 1 }
variant_count_confirmed: true
```